Someone integrating the Zoom Meeting SDK into an Unreal Engine project is given nine documents to read in sequence. First comes `unreal.md`. Two concept files follow, one on the lifecycle workflow and the next on architecture. Fourth is an example of the join/start pattern, and fifth is a file of high-level scenarios. Positions six to eight hold references: the Unreal reference map, environment variables, then versioning and compatibility. The ninth file deals with common troubleshooting issues. This order is set by `zoom-meeting-sdk-unreal`, a skill of the Zoom plugin in Anthropic's `knowledge-work-plugins` repository.